Two conditions decide whether a file generated by Claude's code execution tool gets a `file_id` in the `content` list of a Bash result on the Claude API. The first is timing: the file has to be in place when that particular command finishes. The second is location: it has to sit at the top level of the fresh, empty directory that the `bash_code_execution` call was given. The command refers to that per-call directory as `$OUTPUT_DIR`, and files written elsewhere aren't returned.